**Regenerating a test case from an edited plan**

After changing the plan that Claude follows to invent test values, the next step in the Claude Cookbook's synthetic test data notebook is to see what the revised plan produces. The procedure has two lines of Python: discard the earlier examples, then request a new test case while still supplying the edited plan. The examples live in `USER_EXAMPLES`, the plan stays in `planning_text`, and the request goes through the notebook's `get_test_data` helper along with the prompt template.

```python
USER_EXAMPLES = []
result = get_test_data(prompt_template, USER_EXAMPLES, planning_text)
```